`RecordingSession::stop()` is the teardown method of the sample recording class in the Zoom plugin's Meeting SDK Bot (Linux) guide. It first calls `unSubscribe()` on the audio helper and on the video renderer, each only if it exists. After that it fetches the meeting recording controller and, if the controller is not null, calls `StopRawRecording()`:

```cpp
void stop(IMeetingService* meetingService) {
    if (audioHelper) {
        audioHelper->unSubscribe();
    }
    if (videoRenderer) {
        videoRenderer->unSubscribe();
    }

    auto* recordCtrl = meetingService->GetMeetingRecordingController();
    if (recordCtrl) {
        recordCtrl->StopRawRecording();
    }
}
```